A backend developer at a property listings startup wants to decide for himself which browser commands Claude is offered and how they are described, and he would like a working example to copy.

The `browser-use-demo` project in Anthropic's claude-quickstarts repository uses a custom tool definition with an explicit input schema, the description of the inputs that a tool accepts. This gives the developer full control over the tool interface. The setup looks like this:

```python
browser_tool = BrowserTool()

def to_params(self):
    return {
        "name": "browser",
        "description": BROWSER_TOOL_DESCRIPTION,
        "input_schema": BROWSER_TOOL_INPUT_SCHEMA,
    }
```

The tool is named `browser`, and its description and schema come from two constants. `BROWSER_TOOL_DESCRIPTION` and `BROWSER_TOOL_INPUT_SCHEMA` are both in `browser_use_demo/tools/browser.py`. Together they are a complete example, and he can use them as the starting point for his own browser automation tool.